**Routing, attribution, and tracing without forwarding**

An operator who wants to route Claude Code requests, attribute them to a developer or session, or trace them through an LLM gateway has inputs that can stop at the gateway itself. None of them has to travel on to the upstream provider. One such input is the credential the developer uses to authenticate to the gateway. The other is the family of request headers that Claude Code prefixes with `x-claude-code-`, written collectively as `x-claude-code-*`.